`claude_code_version_too_old` is the error code that the Claude Messages API (`POST /v1/messages`) returns, with HTTP status 400, to an outdated Claude Code. The version that sent the request is older than a required minimum, and that minimum comes from either the requested model or the organization. The fix is to update Claude Code and then retry the request.